**Reaching Anthropic about a Claude directory submission**

The right channel depends on what kind of submission it is. A developer asking about an MCP connector writes to `mcp-review@anthropic.com`. For a plugin bundle there is an email route, `directory@anthropic.com`, but answers from it may come late. The other route for a plugin bundle is inside the developer portal at claude.ai/directory/manage: the plugin's menu, where the developer picks **Get help** or **Contact Anthropic**.